The `anthropic_service_account` resource in the Anthropic Terraform provider (public beta) exposes seven read-only attributes, all Strings. `id` is the tagged ID of the service account. `created_at` and `updated_at` record when it was created and last updated. `archived_at`, if set, means the service account is archived. The remaining three are `created_by_actor_id`, `updated_by_actor_id` and `archived_by_actor_id`, which identify the actors behind those events.